# Decision Guide: Which Status Fits an MCP SEP That Was Closed or Replaced?

A Specification Enhancement Proposal (SEP) is the primary way to propose a major change to the Model Context Protocol (MCP). Four SEP statuses describe proposals that were turned down, pulled back, replaced or closed. They are not interchangeable, because each one names a different cause. To pick the right term, identify what happened to the proposal.

**Did the Core Maintainers turn it down?** The status is Rejected. This label records a decision by the Core Maintainers against the proposal.

**Did the author pull it back?** The status is Withdrawn. Here the action came from the person who wrote the SEP. Calling such a proposal "rejected" wrongly attributes the outcome to the Core Maintainers.

**Did a newer SEP take its place?** The status is Superseded. A more recent proposal has replaced this one, so the newer SEP is the one to look for.

**Did it lack a sponsor?** The status is Dormant, which applies to a SEP that has no sponsor and was closed after 6 months.

| What happened to the SEP | Status |
| - | - |
| Core Maintainers rejected it | Rejected |
| Its author withdrew it | Withdrawn |
| A newer SEP replaced it | Superseded |
| No sponsor, closed after 6 months | Dormant |

Of these four labels, only Rejected is defined by a Core Maintainer decision. Withdrawn points to the author, Superseded points to another SEP, and Dormant points to a missing sponsor and the 6-month period.